# Decision guide: optional fields for a `userConfig` option in a Claude Code plugin

`userConfig` in a plugin's `plugin.json` lists the values that Claude Code asks the user for. Beyond the mandatory `type`, `title` and `description`, pick optional fields by what the value needs.

| Need | Field | Effect |
| :- | :- | :- |
| The value can't be blank | `required: true` | The configuration dialog refuses an empty value |
| A fallback exists | `default` | Used when the user provides nothing; a string, number, boolean or array of strings |
| Several strings | `multiple` | A `string` option may hold an array of strings |
| A numeric range | `min` / `max` | Bounds for a `number` option |
| A fixed set of choices | `options` | Accepted values for a `string`, shown as a picker in `/config` |
| A secret such as a token | `sensitive: true` | Input is masked, and the value goes to Claude Code's credential store instead of `settings.json` |

**Check versions before using `options`.** The field requires Claude Code v2.1.271 or later, and users on earlier versions can't load a plugin that declares it on any field. It applies only to a `string` option that is neither `multiple` nor `sensitive`. Pair it with a `default` from the list or with `required: true`.

**Consider visibility in `/config`.** From Claude Code v2.1.269, each option of each enabled plugin has a row in the `/config` panel. Two choices in the table remove that row: `sensitive` and `multiple`.

A masked token, which has no `/config` row, looks like this:

```json
{
  "userConfig": {
    "api_token": {
      "type": "string",
      "title": "API token",
      "description": "API authentication token",
      "sensitive": true
    }
  }
}
```